Computer use, workflows heavy on vision, the engineering of complex systems, refactoring at large scale, and coding agents that work autonomously for multiple hours are all example use cases for one Claude model, Claude Opus 5.6. A different set belongs to another model: analysis taken all the way to a finished deck, spreadsheet, or document, deep research with multiple steps, and hours-long agent sessions. For that set, the model to consider starting with is Claude Fable 5.2.